Hana wants to chart how one week's usage moved hour by hour across her company's claude.ai Projects, to see when a launch caused a spike. A single request for seven days of hourly data is beyond what is allowed.

The Claude API's Get Token Usage By Dimension endpoint (beta; `read:analytics` or Admin API key; Project grouping is Claude Enterprise only) limits the range when grouping only by `claude_project_id`, by Project tags, or by both. With `time_bucket_width` `1h` the range may span at most 3 days, and with `1m` at most 6 hours. Hana can split the week into windows like this one:

```
GET /v1/organizations/analytics/usage?starting_at=2026-03-02T00:00:00Z&ending_at=2026-03-05T00:00:00Z&group_by[]=claude_project_id&time_bucket_width=1h
```

A parent organization's API key is more restricted. It can group by `claude_project_id` only with daily buckets or none, and it can't group by a Project tag.